**Q: Doesn't `hillclimb` just try every combination in a grid until the budget runs dry?**

It doesn't work that way. The Claude API skill's `hillclimb` search moves in rounds, and each round tests exactly one proposed change by running the full task set. A change survives only when two things hold: the metric moved, and the usage data shows the mechanism the search predicted. In Anthropic's first tau2-bench retail search, for example, lowering Claude Opus 5's effort to `low` was confirmed by output tokens falling 34% while the number of calls stayed flat. The search ends once three consecutive rounds bring nothing. It then reruns the winning configuration on fresh runs to confirm the result.